A security-minded reviewer, Anan, knows that Claude Code guards its `.claude` configuration folder, so he is surprised that plan files and memory notes inside it aren't treated the same way.

`.claude` is a protected directory, where each permission mode applies special write rules, but it has exceptions, such as:

- Claude's own git worktrees under `.claude/worktrees/`
- The current session's own plan files in `~/.claude/plans/`, or in the configured `plansDirectory`
- A background session's own scratch directory at `~/.claude/jobs/<id>/tmp/`
- Markdown files in the project's auto memory directory, such as `~/.claude/projects/<project>/memory/`
- Markdown files in a subagent memory directory, such as `.claude/agent-memory/`

The two memory exceptions apply only in sessions started without `--restricted`. If Anan wants those Markdown files kept protected, he starts Claude Code with `--restricted`, which requires v2.1.248 or later.